**Why beta message content may be `undefined` in TypeScript**

Mapping over a beta message's blocks needs a guard in `@anthropic-ai/sdk` v1:

```typescript
const types = Array.isArray(message.content) ? message.content.map((block) => block.type) : [];
```

The reason is the system member of `BetaMessageParam`, whose `content` is optional. That member alone carries `clear_at` and `output_config`. System content is narrower than user or assistant content too: a string or text blocks, with `tool_addition` and `tool_removal` blocks added in `beta`. An image block there is a compile error.